A smart-home assistant declares a single generic tool that runs any device action by name. The actions themselves are listed in the system prompt. When a user pairs a new thermostat mid-chat, the app regenerates that list. The `tools` array never changes, so the developer assumed that history was stable.

On Claude Sonnet 5.5, which has preserved thinking on the Claude API, the `signature` on each `thinking` block also records the top-level `system` prompt. With callable tools named in the prompt behind one dispatcher tool, adding or removing one is a system prompt edit. Replayed thinking blocks then fail to match, and the reasoning is dropped or the request errors.

The developer should keep the system prompt fixed for the whole conversation and announce each change in an appended message. For a new action, the message follows the form "You can now call X", with the thermostat action's name in place of X.